An architect is pitching a service split to leadership. No code exists yet and no pull request is open, but he wants a status page that shows the plan.

The project-artifact skill, a Claude Code plugin skill in anthropics/claude-plugins-official, has a rule for this proposal stage. The Workstreams tab holds the planned X.Y sequence, in which X is the stage and Y numbers the PRs that can land in parallel within it. The entries carry `next` pills, the small status labels defined by the page template's CSS.

Where per-PR detail would normally list commits, the text reads "no commits yet — fills in once the branch is cut". The skill specifies this wording rather than invented SHAs (commit hashes), so leadership sees the intended order of work and no made-up history.